A ski resort's guest assistant sends a long guide to trails, lessons and lift passes with every Claude API call. The developer turned on prompt caching to shorten the wait, but the prompt opens with the current time and the live lift status, and replies came no faster.

The order of the prompt is the problem. Anything dynamic placed above the cache breakpoint, the marker below the content being cached, makes the prompt read cold, without the benefit of the cache. For a long prompt that is read again on every call, static content goes first. The resort guide belongs at the top, followed by the breakpoint, with the time, the lift status and the guest's question below it. The developer then times the old and new order in the same run, with the cache warm, and checks quality on the project's eval.